**Why a cached prefix can stop short of the final block**

A Claude API request with top-level `cache_control` may end up cached only to a point before its last block, or may not be cached at all. The first outcome occurs when the last block cannot serve as a cache target: the breakpoint, which marks the end of the cached prefix, silently falls back to the closest earlier block that qualifies. The second occurs when nothing in the request qualifies. Both outcomes are the defined fallback behavior of automatic caching, the mode in which the system places the breakpoint for the developer.